The `browser_state` block, which reports tabs for the Claude API's browser use tool (`browser_toolset_20260801`), is subject to limits that the API enforces. Each `tab_id`, `title`, and `url` may be at most 4,096 characters long, and `tab_id` must be non-empty. None of the three may contain control characters, newlines included, or Unicode line or paragraph separators. A single block may list at most 100 tabs in `tabs` and at most 200 entries in `state_changes`, the field that reports a call's side effects.